**Q: We have a lot of staff to put on Zoom Phone, and I'd rather not do them one at a time. Is there a bulk option in the API, and how do I see who's already there?**

There is a batch path, `/phone/users/batch`, and it takes two methods. The Zoom Phone API reference in the partner-built Zoom plugin (anthropics/knowledge-work-plugins) lists `POST` for batch adding users, with the operation ID `batchAddUsers`, and `PUT` for updating multiple users' properties in batch, with the operation ID `updateUsersPropertiesInBatch`. To list the phone users, call `GET /phone/users` (`listPhoneUsers`).

```
GET  /phone/users         listPhoneUsers
POST /phone/users/batch   batchAddUsers
PUT  /phone/users/batch   updateUsersPropertiesInBatch
```

The batch update uses `PUT`, whereas updating one user's profile uses `PATCH /phone/users/{userId}`.